**"What can Claude reach from this channel?"**

Reading a Slack channel returns settings like `enabled`, `model` and `instructions`, which say nothing about the connectors or repositories attached there. That access is grouped in Claude Tag Bundles, and the lookup runs in reverse: go through each Bundle and list its targets, meaning its channel and workspace attachments. No endpoint answers directly for one channel or workspace. The result is still partial, because targets don't show all of Claude's access. The Claude Tag API is in beta for Claude Enterprise only.